**A 409 after retrying a Claude Tag credential request**

A 409 on a repeated request to add a credential to a Claude Tag Bundle means the credential was already stored, so resending after a timeout or a 5xx error is allowed. Successful storage says nothing about whether the secret works, because the secret is never tried against the service. The secret also cannot be read back, since no response includes it. This describes Create Bundle Credential, `POST /v1/organizations/claude_tag/bundles/{bundle_id}/credentials`, in Anthropic's beta Organization API.